**Design note: splitting a RAG system for Claude into two phases**

A retrieval-augmented generation (RAG) system, which supplies Claude with relevant text from your documents, divides at one point in time: the moment a user submits a query. This note assigns each piece of work to one side of that line.

**Ahead of time.** Three tasks need only the documents. The system chunks the source text, generates an embedding (a list of numbers representing the text) for each chunk, and stores the embeddings. All three are preprocessing and finish before any question arrives. The pipeline then pauses and waits for a user.

Two details belong to this phase. The first is normalization: before storage, every embedding is scaled so that its magnitude is 1.0. A two-number vector of [0.97, 0.34], for instance, is stored as [0.944, 0.331], a point on the edge of a unit circle. The embedding API typically does this automatically, although the team should understand that it happens. The second is the storage layer. The normalized embeddings go into a vector database, a specialized kind of database optimized to store, compare and search long lists of numbers.

**After a query arrives.** The remaining tasks depend on the question and cannot run earlier. The system embeds the query, searches the vector database for the most similar stored embedding, and builds the prompt for Claude. These run every time a user submits a query.

**Shared dependency.** Both phases use one embedding model. The query passes through the model that embedded the chunks, and its vector is normalized too.